# How to Run a Risky Refactor with a Planning Teammate in Claude Code

This procedure uses agent teams, an experimental Claude Code feature that is off by default. Set `CLAUDE_CODE_EXPERIMENTAL_AGENT_TEAMS=1` in settings.json or your environment first. The *lead* is your main session, and a *teammate* is a separate Claude Code instance that the lead spawns.

**1. Start the lead in plan mode.** A teammate spawned while the lead is in plan mode also stays in plan mode until its plan is ready.

```bash
claude --permission-mode plan
```

**2. Ask for the teammate.**

```text
Spawn an architect teammate to refactor the authentication module.
```

**3. Give direction while it plans.** Every teammate is a full, independent session that you can message yourself. In in-process mode, where teammates run inside your main terminal, pick it in the agent panel with the up and down arrow keys, press Enter, and type. In split-pane mode, switch to its pane.

**4. Expect immediate approval.** The finished plan goes to the lead as a plan approval request. Provided you haven't changed the teammate's permission mode since it was spawned, Claude Code approves the request on arrival, and the lead never reviews it. The teammate leaves plan mode and starts implementing under the lead's current permission mode. If the lead is still in plan mode, the teammate gets Manual.

**5. End the session gracefully.** Refer to the teammate by its name, here assumed to be architect:

```text
Ask the architect teammate to shut down
```

The lead sends a shutdown request, which the teammate can approve and then exit, or reject with an explanation. In in-process mode you can also stop the selected teammate by pressing `x`.